Duvo, a startup whose AI agents run procurement and supply chain work for large retail and CPG companies, is built entirely on Claude. It uses the Claude Agent SDK, a collection of tools for building agents on top of Claude Code, to orchestrate across workflows. Every API call that Duvo makes runs under Anthropic's Zero Data Retention mode. Anthropic's case study reports that Duvo reached production deployment within days of adopting the SDK.